**Changing settings without hand-editing JSON**

Every time Claude Code wants to run his test command, Elliot has to approve it, and he is unsure which settings file to open or what to write in it. The bundled `/update-config [request]` skill lets him state the change in plain language, and Claude edits the matching `settings.json` file:

```
/update-config allow the npm test command
```

Allowing a command is one typical request. Setting an environment variable and adding a hook are others that the skill handles the same way.

Not every preference belongs here. For options such as the theme and the model, Elliot should use `/config` instead of `/update-config`.